The deployment's client in Keycloak holds a copy of the key set of a self-hosted Claude Managed Agents deployment, imported on its **Keys** tab, and the **JWT Authorization Grant** identity provider holds another in **Validating public key**. When a new key set arrives, replace both copies at once. Next, open the client's **Settings** tab and click **Save**. Without that click, a key that was removed from the set can keep working.